A developer looking for the credentials that sign Zoom Scribe requests may meet three different namings across Zoom's AI Services pages. Some say `API key` and `API secret`, others `SDK key` and `SDK secret`, and others `Build platform credentials`. When writing code, each should be read as the issuer and secret used to sign the Build-platform JSON Web Token, and the labels shown in the current portal UI should be checked before release. That guidance, and the observation that the labels are inconsistent, come from the Scribe skill of the partner-built Zoom plugin in anthropics/knowledge-work-plugins.